Users of Chloe's command-line trip planner stare at a blank terminal until Claude's whole reply arrives. She wants words to appear as they are produced, while her Go functions still get called.

The Anthropic Go SDK provides `BetaToolRunnerStreaming` for streaming responses with tools. It is created with `client.Beta.Messages.NewToolRunnerStreaming` and consumed with two nested loops: `AllStreaming(ctx)` yields event iterators, and each iterator yields an event and an error. Reading text takes two type switches, first on the event to `anthropic.BetaRawContentBlockDeltaEvent`, then on its `Delta` to `anthropic.BetaTextDelta`.

```go
runner := client.Beta.Messages.NewToolRunnerStreaming(tools, anthropic.BetaToolRunnerParams{
	BetaMessageNewParams: anthropic.BetaMessageNewParams{
		Model:     anthropic.ModelClaudeSonnet5_6,
		MaxTokens: 1024,
		Messages: []anthropic.BetaMessageParam{
			anthropic.NewBetaUserMessage(anthropic.NewBetaTextBlock("What's the weather in Tokyo?")),
		},
	},
})

for eventsIterator := range runner.AllStreaming(ctx) {
	for event, err := range eventsIterator {
		if err != nil {
			log.Fatal(err)
		}
		switch e := event.AsAny().(type) {
		case anthropic.BetaRawContentBlockDeltaEvent:
			switch delta := e.Delta.AsAny().(type) {
			case anthropic.BetaTextDelta:
				fmt.Print(delta.Text)
			}
		}
	}
}
```

The `tools` value is her list of `BetaTool` values.